A real-estate chat assistant routes each turn separately, sending some questions to Claude Haiku 5.5 and others to Claude Opus 5.5. The instructions, tools and history are identical across calls, yet the cache misses after a switch.

Prompt caching on the Claude API reuses an already processed prefix of a request, marked with `cache_control`. These caches are model-scoped, so an entry written while using Claude Haiku 5.5 cannot be read by a request to Claude Opus 5.5. Changing `model` mid-conversation invalidates the entire cache.

The developer should choose a model when the conversation starts and keep it. If the aim is to vary how hard the model works, per-message effort does so on one model without invalidating the messages cache. It is a `role: "system"` message with `content: []` and `output_config: {effort: ...}`, under the beta `mid-conversation-output-config-2026-07-01`, supported on Claude Opus 5.5 and on Claude Haiku 5.5 with thinking on.